An MBA student preparing a valuation case cannot decide which sales figure to start his forecast from, or how each future year should follow from the one before it.

The `dcf-model` skill, a discounted cash flow (DCF) builder in the model-builder plugin of Anthropic's financial-services GitHub repository, sets out a three-part method. Claude is told to start with the latest actual revenue, either last twelve months (LTM) or the most recent fiscal year. It applies a growth rate for each projection year, and it shows both the dollar amounts and the calculated growth percentage. The formula structure is:

```
Revenue(Year N) = Revenue(Year N-1) × (1 + Growth Rate)
Growth %(Year N) = Revenue(Year N) / Revenue(Year N-1) - 1
```

Elsewhere the skill requires every projection to be a live Excel formula, so the student's forecast changes when he changes a growth assumption.